**I only want cache diagnostics when something looks off. Can I skip `diagnostics` on early turns and add it at, say, turn five?**

Turn five would have nothing to look up. On September 9, 2026, the Claude API began storing a request's fingerprint, the record that a later turn refers to through `previous_message_id`, only when that request includes the `diagnostics` object. A request that sent only the `cache-diagnosis-2026-04-07` beta header was still accepted, but no fingerprint was stored for it. When a later turn points `previous_message_id` at a request without a fingerprint, it reports `previous_message_not_found`. Include `diagnostics` on every turn of the conversation. The first turn has no earlier message, so it sends:

```json
"diagnostics": {"previous_message_id": null}
```